**Reading Zoom's granular OAuth scope names**

The partner-built Zoom plugin in Anthropic's knowledge-work-plugins GitHub repository includes a lookup file, `skills/oauth/references/granular-scopes.md`. It pairs each Zoom API endpoint with its granular OAuth scopes, the permission strings tied to that endpoint, and it credits developers.zoom.us/docs/integrations/oauth-scopes-granular/ for the data.

Scope names in the file share one shape: `product:action:resource`, optionally followed by `:admin` or `:master`. In `cloud_recording:read:recording_settings:master`, the product is `cloud_recording`, the action is `read`, the resource is `recording_settings`, and the suffix is `:master`.

Zoom Mail shows the pattern clearly. For mailbox delegates, the resource stays `setting_delegate` while the action changes: `email:write:setting_delegate` grants access, `email:delete:setting_delegate` revokes it, and `email:read:setting_delegate` fetches one delegate. Listing delegates uses a different resource, in `email:read:list_setting_delegates`. Email filters are built the same way, with `email:write:setting_filter` for creating, `email:read:setting_filter` for getting, `email:delete:setting_filter` for deleting and `email:read:list_setting_filters` for listing. All eight of these scopes also come in an `:admin` variant.

Cloud Recording, whose scopes begin with `cloud_recording`, adds a third form. Most of its endpoints appear with a base scope that has no suffix, an `:admin` variant and a `:master` variant. The file departs from that rule in two places. Both transcript endpoints lack a `:master` form, and the endpoint that lists an account's recordings lacks a base form.